**Q: Every single time I resume this Claude Code session, it warns that my custom agent is "no longer available." Shouldn't it remember after the first time? And are there sessions that never show the warning?**

It repeats because Claude Code doesn't save the fallback to the session. When the custom agent is missing, the session continues with the default tools, and the warning returns on each resume until you act, by re-creating the agent or resuming with `--agent <name>` for an agent that exists.

Two cases don't produce the warning. The built-in `claude` agent doesn't trigger it, since falling back to the default toolset changes nothing for that agent. Sessions using `--input-format stream-json` don't show it either, because the Agent SDK supplies agents after startup.